Viewers of a chess-streaming site wait for move-by-move commentary that the Claude API writes. The developer has finished choosing a model and an effort level, and rephrasing the instructions is the only thing he still wants to try. He asks for an automated search over phrasings straight away.

`/claude-api latency-optimize` puts one step in front of that search. It first answers for his code, using the Output tokens lever: where wording can shorten the wait, and where it can't. After that answer, it offers `/claude-api hillclimb` with the goal "Cut latency" once. That subcommand tries wordings against the project's eval, which is its check of answer quality, and a yes carries the work on in the same session. If the site has no runnable eval, the missing eval is handled before any `hillclimb` run.